A plant with no connected systems and no sensor readings can still have a breakdown diagnosed and carried into its next production report with Anthropic's Claude for Manufacturing plugin. Extra sources are used where they exist: uploaded photos, an export from the historian that stores sensor data, and a connector to a computerized maintenance management system (CMMS) supplying assets, history and preventive maintenance plans. Limble serves as the worked CMMS example. The skill with these optional inputs, whose compatibility note opens "Requires none," is `breakdown-to-next-report`.